Analyst-grade intelligence drawn from unstructured data, across millions of signals and with no loss of the accuracy that makes output actionable: that was the model requirement for a company trying to automate the whole Continuous Threat Exposure Management (CTEM) cycle of identifying, prioritizing, validating, and remediating exposures. The aim was attacker speed with a senior analyst's accuracy, and distilling such intelligence at scale was the obstacle. The company was Kai, which selected Claude as its analysis layer, as its claude.com case study describes.